The autonomy block, Anthropic's system prompt text for keeping Claude Fable 5.1 working through a task, draws a line between actions to take and actions to pause on:

```text
For reversible actions that follow from the original request, proceed without asking. Stop only for destructive actions or genuine scope changes the user must decide.
```

Some products need the model to stop for particular confirmations as well. In that case the developer lists them in an added sentence, placed after the block's opening sentence, which tells the model that the user isn't watching.